**Sizing a trial that compares means**

Comparing a mean change between two groups starts from an expected difference, backed by 2-3 similar trials, and a common standard deviation. The protocol names its test as a two-sample t-test or as ANCOVA (analysis of covariance) adjusting for baseline. Typical settings are 80% power and a two-sided alpha of 0.05, with 1:1 allocation unless a different ratio is given. Per-arm and total sample sizes complete the account. This is the continuous-endpoint template for protocol Section 9.2 in the clinical-trial-protocol skill, which Anthropic publishes in anthropics/life-sciences.